**Which secrets belong inside a per-customer agent sandbox?**

*Designing this now: one sandbox per customer, usage billed through Linked billing. What goes in, what stays out?*

One OAuth token goes in: the access token of the customer that the sandbox serves. The refresh token stays out, and so does every other customer's token. Your back end owns the refresh. It exchanges the refresh token for a new pair and sends each new access token to the sandbox.

There is also required reading. Before building this, go through section 4.1(b) of the [Linked Billing Beta Terms](https://www.anthropic.com/legal/linked-billing-terms), and take any question about it to your Anthropic account team. Linked billing is part of Claude Platform OAuth, a Beta Service that might not be suitable for production use.